Checking on Apache Airflow in the middle of a coding session can be done from the terminal, without leaving that session. An engineer might want to see which DAGs (pipeline definitions) exist, start a run, look through task logs or confirm that the environment is healthy. The Astronomer Data Agents plugin for Claude supplies a command-line tool for tasks like these, and the tool is named `af`.